**Can I revoke the server's permissions on our previous bucket now?**

*We moved our self-hosted Claude Managed Agents file storage to a new bucket last week, and I'm tidying up access grants.*

Leave those permissions in place if you still need the older files. In the Files API, which is in preview on self-hosted Claude Managed Agents, a file stays in the store where it was first saved. After a store change, the server can keep reading files from an earlier bucket, on the condition that it still has access to that bucket. Revoking the grant removes that condition, and the files weren't copied to the new bucket.

Keep both the bucket and the server's access to it. Only buckets work this way. Files in an earlier directory store return a `500` error until the server is changed back to that directory.